**Interrupting Claude from Python code**

An interactive application built on the Python Agent SDK may need to cut in after a request has been sent. Sending an interrupt signal is possible only in streaming mode, which is the mode that `ClaudeSDKClient.query()` uses for its requests. The call that sends the signal is `await client.interrupt()` on a `ClaudeSDKClient` instance.

```python
import asyncio
from claude_agent_sdk import ClaudeSDKClient


async def main():
    async with ClaudeSDKClient() as client:
        await client.query("Create a Python web server")
        await client.interrupt()
        async for message in client.receive_response():
            print(message)


asyncio.run(main())
```